The hill-climbing plan is a three-part agreement that needs a clear yes before any file of a Claude-powered app is changed in pursuit of a better eval result. Part one is a scope table with "will change" and "won't touch" columns listing files and knobs. Part two settles who applies changes. Part three is a short paragraph on how the loop will run. With the plan approved, the owner can trust the loop to run without frequent check-ins.